Before committing to a design, a pharmacologist wants a readable overview of similar trials, FDA guidance and published protocols for his compound, in a file he can pass to colleagues.

Research Only Mode of the clinical-trial-protocol-skill, found in the anthropics/life-sciences repository, produces that overview. The mode runs only Steps 0-1: initializing the intervention and researching similar protocols. After Step 1 completes, the skill tells Claude to read the waypoint files, which hold the workflow's saved data, and generate a comprehensive, well-formatted markdown summary. That summary is saved here:

```
waypoints/research_summary.md
```

Claude is then instructed to display a completion message with the key findings and to offer two ways forward, continuing with the full protocol or exiting. The pharmacologist can stop with the summary or carry on into protocol drafting.